A tool schema in the Claude API specifies the shape of what Claude passes to a tool, and it enforces that shape. This makes tool use a fit for structured, guaranteed-shape outputs. When an application needs a JSON object with specific fields, as opposed to prose that happens to contain the information, the developer defines those fields in the schema. Claude's call then arrives as a `tool_use` block with a JSON object of arguments.